Rafael, a paralegal, is updating records after his employer rebranded. He opens the employment-law tool to enter the new company name and wonders whether he must repeat the edit in every other legal plugin the team uses.

With Anthropic's anthropics/claude-for-legal repository, he does not. The `customize` skill of the employment-legal plugin treats company name, industry, jurisdictions, practice setting and stage as shared-profile changes. Claude is told to write them to the common file:

```
~/.claude/plugins/config/claude-for-legal/company-profile.md
```

Because that file is shared across all 12 claude-for-legal plugins, Claude is also to tell him how far the edit reaches. The skill's wording is: "This change affects all 12 plugins — any plugin that reads your jurisdiction footprint now sees [new value]." Rafael runs `/employment-legal:customize` once and makes the change there.